To keep the Claude Code Agent running continuously with files that persist, one container stays always on (`desiredCount: 1`) as an ECS service, inside an ECS Fargate cluster that handles orchestration. Its images are stored in an ECR repository, and its persistent storage is an EFS file system protected by daily AWS Backup snapshots with 35-day retention. The cluster, service, repository and file system are the four core resources that the infrastructure README of the archived anthropics/riv2025-long-horizon-coding-agent-demo repository lists for its AWS CDK stack.